**Q: First start of the Claude Science desktop app on Windows is really slow. What's it doing?**

Two jobs run before the window appears. After you open Claude Science from the Start menu or the desktop for the first time, it sets up the sandbox and downloads its app window engine, about 150 MB, from `downloads.claude.ai`. A notice shows progress, and later starts are quicker. Once the window is open, the starter Python and R environments continue setting up in the background for several minutes.

Note that the standalone Claude Science desktop app has closed and is no longer offered for download. Access ended on December 16, 2026 (January 8, 2027 for Enterprise), and Claude Science is now in Claude.